**`message_start` sometimes shows my model, sometimes the backup**

*Hi! Both streams fell back, yet the first event names different models. Claude API, server-side fallback beta. What decides it?*

The timing of the refusal decides it. If the requested model refuses before producing any output, the first event is held until the fallback attempt starts, and `message_start` names the fallback model. The `fallback` block and the answer follow.

If the refusal comes partway through, `message_start` has already gone out naming the requested model. The open block closes, the `fallback` block arrives, and the fallback model continues on the same stream. To learn who answered in that case, read `to.model` from the last `fallback` block, or find the `fallback_message` entry in the final `message_delta`.